A dropped event stream or a process restart can interrupt a TypeScript client in the middle of a Claude Managed Agents session. Recovering requires knowing the state of every tool call, and the session's events supply that knowledge. The reference custom tool loop, built on the SDK's beta sessions API, tracks per-call state from those events, so reconnecting and restarting both work. The simpler streaming example for custom tools handles neither case.